**Q: I just wrote my first MCP server. Is there a sensible order for testing it with the MCP Inspector, or do I just click around?**

There is a four-step loop that works well with the MCP Inspector, the tool for testing Model Context Protocol (MCP) servers.

1. Start with the CLI. `--method initialize` confirms that the server starts, handshakes and reports its capabilities.
2. Move to the web client to explore, using its schema-driven forms, rendered results and Protocol tab.
3. Test the edges: invalid inputs, missing required prompt arguments, concurrent calls and, for HTTP servers, both protocol eras.
4. Return to the CLI and lock in what you found as a CI assertion, piping `--format json` output to `jq -e` with `--stored-auth-only`.

The clicking around belongs in step two, after the CLI check has passed.